A board-game rules helper sends the same thick rulebook with every player question, and most of its bill comes from rereading that cached text. It has used `claude-fable-5` from the start, and the developer assumes all Fable versions charge alike.

Cache-read prices differ by model. Claude Fable 5 (`claude-fable-5`) and Claude Mythos 5 (`claude-mythos-5`, verified organizations only) are an earlier release. They match Claude Fable 5.1 in tier, limits and per-token pricing with one exception: cache reads cost $1 per million tokens (MTok) rather than $0.25. Reading 100 MTok from cache costs $100 on Claude Fable 5 and $25 on Claude Fable 5.1.

Both older models are still served and selectable by id, so nothing forces a move. Claude Fable 5.1 adds three breaking API changes over them. For new work, prefer `claude-fable-5-2`.